Solar installers pay for their own Claude usage in an app that explains energy output to homeowners. The roadmap adds two things: having Claude run code over meter readings, and producing monthly summaries as one bulk job. The developer assumes installers will pay for both.

Linked billing, in beta on the Claude API, can't charge a customer for either kind of request:

- A request that bills a customer and uses billable code execution features gets a `400 invalid_request_error`. Send it as the app's operator service account, billed to you.
- A request inside a Message Batch that bills a customer produces an `errored` batch result with `invalid_request_error`. Send it billed to you.

The app's maker has to budget for these costs. If Anthropic has limited the maker's organization to billing customers, that fix is unavailable: such an organization can't pay for requests itself and can't use Message Batches.